**`asyncio.gather` with one `query()` per entry point**

`asyncio.gather` is how the Claude Cookbook's vulnerability detection agent tutorial (April 22, 2026) suggested scaling to a real repository. The pipeline first writes a threat model, and you then spawn one `query()` call, the Python Claude Agent SDK's stateless one-shot call, for each entry point in that threat model. Gathering them runs the searches together. Use it only on code that you are authorized to assess.

```python
import asyncio
from claude_agent_sdk import ClaudeAgentOptions, query

options = ClaudeAgentOptions(
    model="claude-opus-4-7",
    cwd="/path/to/checkout",
    allowed_tools=["Read", "Grep", "Glob"],
)

async def hunt(entry_point):
    prompt = f"Find memory-safety bugs reachable from {entry_point}."
    return [message async for message in query(prompt=prompt, options=options)]

entry_points = ["parse_alpha", "parse_bravo", "parse_charlie"]
results = await asyncio.gather(*(hunt(e) for e in entry_points))
```